A `deny` on `addin.access` with an `open_file` resource blocks the Claude for Office add-in on documents that carry a given Microsoft Purview sensitivity label. The statement belongs in `access_policies` and matches the label by GUID, and its `description` is optional. The access-policies command of the claude-for-msft-365-install plugin calls this rule the common ask.

```json
{
  "effect": "deny",
  "action": "addin.access",
  "resource": {
    "type": "open_file",
    "identifiers": [{ "type": "mip_label_guid", "equals": "<guid>" }],
    "description": "Highly Confidential"
  }
}
```